`project_name` is the field of Get Project Usage that supplies a name for a project whose ID starts with `chan_` in Claude Platform's Usage and Cost Analytics API (beta project reports, header `analytics-usage-cost-2026-08-24`). Get Chat Project Usage is the wrong call for these IDs. The field, spelled `projectName` in Java and PHP and `ProjectName` in C# and Go, is `null` for a private project, a deleted project, or a project with no name. That empty value is `None` in Python, `nil` in Ruby, `Optional.empty()` in Java, and `""` in Go. Such IDs might not be matchable to names.